**Why drafted emails are copied by hand**

Letting the owner preview formatting in their sending platform first is the reason a worked example in Anthropic's small-business plugin gives for leaving emails unstaged. In that example, the boutique's social posts end up scheduled in HubSpot, while the email content for June 5 remains a draft. The owner pastes it into their own email tool whenever they are ready to send it. This split between scheduled social posts and manually copied emails belongs to the canva-creator skill.